**Briefing: What the beehiiv Connector Says It Reaches**

*How wide is the access that the beehiiv connector claims to give Claude?*
Its listing in the Claude marketplace says that Claude plugs directly into a user's beehiiv workspace and "has access to your entire beehiiv ecosystem, from podcasts and automations to segments, products, monetization data, and more."

*What benefit does the listing promise?*
It speaks of deeper insights, more tactical support for the business and streamlined operations. These are the listing's own claims.

*Which tools line up with podcasts and segments?*
Tools are the named operations that the connector provides to Claude. For podcasts, they include `delete_podcast_episode` and `delete_podcast_show`. Segments appear in `add_segment_to_newsletter_list`.

*Do products and ads have tools of their own?*
Products appear in `duplicate_product`, and ad reports appear in `get_ad_report`.

*Is community management included?*
Two tools name it. One is `create_community_invite` and the other is `ban_community_member`.

*What else is on the tool list?*
The beehiiv connector also includes `get_asset` and `get_author`, which share the `get` prefix with `get_ad_report`. Image generation appears as `generate_image`, and `discover_publications` is named for discovering publications. These four refer to assets, authors, images and publications, none of which is among the areas that the listing's description spells out before its closing "and more."